**Q: I couldn't get to London for Code w/ Claude in 2026. Were the talks recorded, and was Tokyo really the next stop?**

Yes on both counts. Anthropic's recap of Code w/ Claude London, dated May 26, 2026, said that recordings of the London keynote and breakout sessions were available for anyone who had missed the livestream. It also said that Code w/ Claude would head to Tokyo next, on June 5–6. For remote viewers, Anthropic said that all Day 1 keynotes and breakout sessions from Tokyo would be streamed live. The recap added that technical tutorials, guides and customer stories inspired by the talks were to follow.